**Thinking block compatibility between Claude Fable 5.2 and 5.1**

Claude Fable 5.2 reads the thinking blocks, the content blocks that carry a model's reasoning, that Claude Fable 5.1 produced. A Messages API conversation that moves from `claude-fable-5-1` onto `claude-fable-5-2` keeps its earlier reasoning for that reason. Compatibility runs in one direction only: Claude Fable 5.1 can't read thinking blocks that come from Claude Fable 5.2.